An engineer building a workflow engine around a managed agent needs to know where a generated deck will land and how her code will find it afterward. The pptx-author skill in Anthropic's financial-services repository, which writes PowerPoint files during headless runs with no Office app open, settles this in its output contract. Claude is told to write the deck to `./out/<name>.pptx` and to create the `./out/` folder if it does not exist. Claude is also told to return the relative path in its final message. The stated reason is that the orchestration layer, the system running the agent, can then collect the file. Her code reads the path from that final message and picks up the deck there.